`z.record()` in a Zod schema and `dict[str, float]` in a Pydantic model are sent by the Claude TypeScript and Python SDKs as an object with no keys. Under structured outputs, which hold Claude's response to a JSON schema, such a dictionary field comes back as `{}` and no error is raised. One fix is to list the keys in the schema:

```json
{
  "type": "object",
  "properties": {
    "north": {"type": "number"},
    "south": {"type": "number"}
  },
  "additionalProperties": false
}
```

The other fix is an array of `{key, value}` items.